**My understanding is that whatever the Claude for Legal plugins produce still has to go past a lawyer. Is that right?**

Yes. The README of anthropics/claude-for-legal says that every output from its plugins is "a draft for attorney review — not legal advice, not a legal conclusion, not a substitute for a lawyer." The word "every" leaves no exception for a particular plugin or kind of output. In the README's terms, a lawyer reviews, verifies and takes professional responsibility for "anything that leaves the building." The role it claims for the plugins is narrower than a lawyer's: they make that review faster, and they do not replace it.